**Plan review: a rollout proposal for Enterprise Frontier Safeguards on Claude Platform on AWS**

A reviewer checks four statements that might appear in a plan for Enterprise Frontier Safeguards (EFS), which is in beta.

**"EFS is free, so the budget line is zero."**
Only the first half holds. Anthropic doesn't charge for EFS, but the cloud provider bills storage, reads, writes and key operations, plus network transfer where it applies. Since Anthropic reaches the bucket from its own regions, transfer costs can be affected.

**"The bucket can go in any region."**
The Amazon S3 bucket needs one of the supported AWS regions, and Anthropic recommends `us-east-1`.

**"Access policy questions can wait until launch."**
If resource control policies (RCPs) in the AWS organization block outside accounts, Anthropic's AWS account needs an exception. Request it early.

**"A Business Associate Agreement (BAA) would cover EFS traffic."**
This is wrong. EFS is neither HIPAA-eligible nor covered under a BAA, and protected health information (PHI) must stay out of any workspace using it. Workloads with PHI go to a separate organization with HIPAA readiness turned on. Enabling HIPAA readiness requires a BAA with Anthropic, and that agreement rules out EFS on two platforms other than Claude Platform on AWS, which matters to a plan that spans platforms.